Up to 200 reconciliation gaps are requested at a time when Claude pulls ledger-versus-on-chain differences from TRES Finance. The variables set that limit, start at offset 0 and always carry the target date that was settled with the user beforehand:

```json
{"limit": 200, "offset": 0, "endDate": "<confirmed-date>"}
```

They feed the GraphQL call `reconciliation(limit: $limit, offset: $offset, endDate: $endDate)`, which is the first fetching step of the `tres-recon-gaps` skill in the TRES Finance plugin for Claude Code.